**Bash tool versus text editor tool**

*Claude should run my test suite, then patch whichever file is broken. One tool or two?*

Each step has a matching Claude API tool. The bash tool runs shell commands in a persistent session that maintains state, so it covers running the tests. The text editor tool views and modifies text files in order to debug, fix, and improve code, so it covers the patch.

Both `bash` and `text_editor` are Anthropic-schema client tools. That means Anthropic publishes their schemas and trains Claude on them, while the execution stays with you. Claude responds with a `tool_use` block, your application runs the command or the edit, and then it returns a `tool_result`.